A technical writer volunteering on the Model Context Protocol (MCP) project keeps a personal note listing who holds which role and how nominations are worded. She wants to know where the project itself planned to keep that information.

SEP-2148, the MCP Contributor Ladder (created 2026-01-15, status Final), which defines the project's roles and advancement criteria, laid out a reference implementation of three steps to be done upon acceptance:

1. Add the contributor ladder to `docs/community/contributor-ladder.mdx`.
2. Create nomination issue templates in `.github/ISSUE_TEMPLATE/`, with checklist templates supplied for Member, Maintainer and Community Moderator nominations.
3. Update the format of `MAINTAINERS.md` so that it reflects role distinctions.

Those locations cover what her note tracks: the rules, the nomination wording and the contributor list. The SEP describes the plan as accepted, and later changes are not reflected in it.